# How to fill in `matter.md` for an ip-legal matter

In the ip-legal plugin of Anthropic's claude-for-legal repository, the matter-workspace skill describes each matter (one client engagement) in a file called `matter.md`. The template is completed from top to bottom.

1. **Start with the work-product header.** It differs by role. It follows the plugin config's `## Outputs` and the `## Who's using this` part of the practice-level CLAUDE.md, the plugin's practice profile.

2. **Complete the title and four fields.**

```markdown
# Matter: [Client] — [short description]

**Slug:** [slug]
**Opened:** [YYYY-MM-DD]
**Status:** active
**Confidentiality:** [standard / heightened / clean-team]
```

3. **Name the Parties**: the client and one or more counterparties.

4. **Pick a Matter type** and give a one-line rationale. The choices are trademark clearance, trademark enforcement, DMCA, patent FTO (freedom to operate), patent infringement, IP clause review, OSS compliance, portfolio maintenance or other.

5. **Write the Key facts** in 2–5 sentences: what the matter is about, who the stakeholders are, what is at stake, and what makes it different from the default posture.

6. **List Matter-specific overrides.** These are deviations from the practice-level posture that apply to this matter and no other. The template's illustrative examples are "Enforcement posture: measured here even though house default is aggressive — counterparty is a key channel partner.", an extra sign-off from marketing before any letter goes out, and clean-team files that stay unreadable even with cross-matter context on. Cross-matter context is the practice-level flag that governs reading across matter folders.

7. **Add Related matters**, each as a slug with one line on why it is related.

8. **Finish with Notes on confidentiality.** For a heightened or clean-team matter, record why that level applies, who may see the files, and whether cross-matter context is permissible even when it is globally on.